The MCP transport carries the connection to a Model Context Protocol server, and it is where credentials are configured when that server is wrapped as Claude Managed Agents (beta) custom tools. The option differs by language:

| Language | Configure |
| --- | --- |
| Python | `http_client` |
| TypeScript | `requestInit` |
| Go | `HTTPClient` |
| C# | `AdditionalHeaders` |
| Java | `.customizeRequest()` |
| PHP, Ruby | `headers` |
| Rust | `.custom_headers()` |

In Python, `streamable_http_client(MCP_SERVER_URL)` with only the URL sends no credentials.